`message_start` is the first event in a streaming response from Anthropic's Messages API. After it come the content blocks, each delivered through a start event, delta events and a stop event. The stream then sends `message_delta` events, and `message_stop` is the final event. Ping events have no fixed position and may be dispersed throughout the stream. This order comes from the evaluation log of the Claude Cookbook guide "Retrieval augmented generation", published July 2, 2024.